**The Python SDK added the beta automatically when I downloaded the eligibility list. Does it do that for the profile update too?**

No. For the update that marks an end customer as eligible for zero data retention (ZDR), you call the beta method and pass the beta yourself, in the SDK and in the CLI. The `anthropic-beta` header must carry `platform-efs-attestation-2026-11-05` and must not carry any beta whose name starts with `user-profiles-`. With the Anthropic Python SDK:

```python
client = anthropic.Anthropic()

profile = client.beta.user_profiles.update(
    "uprof_011CZkZCu8hGbp5mYRQgUmz9",
    policy_attestations={
        "efs_edc_20261119": {
            "type": "list",
            "eligibility_list_id": "elst_011CZkZEw1jJdr7oATSiWoB2",
        },
    },
    betas=["platform-efs-attestation-2026-11-05"],
)
```

Replace both IDs with your own user profile ID and list version ID. A missing beta header returns a `400`.